# Troubleshooting: Shift+Enter submits the prompt in Zed's terminal

**Symptom.** You run the Claude Code CLI in Zed's terminal, press Shift+Enter to start a new line, and the message is submitted.

**Cause.** Zed belongs to the group of terminals, along with VS Code, Cursor, Devin Desktop, and Alacritty before 0.16, that need a Shift+Enter keybinding written into their configuration file.

**Fix.** Run `/terminal-setup` once in Claude Code. Do it directly in Zed's terminal and not in a tmux or screen session, since the command must write to the host terminal's configuration. For Zed, it updates `keymap.json` in place.

**A new `.bak` file appeared.** This is expected. When the keymap already holds bindings and none of them is a Terminal `shift-enter`, Claude Code copies it to a backup in the same directory, with a name like `keymap.json.1a2b3c4d.bak`, before merging in the new binding. Your other keybindings and your comments are kept.

**The command printed a block and the file is unchanged.** Claude Code leaves `keymap.json` untouched in three cases: it can't read or parse the keymap, it can't make the backup, or it can't verify the merged result. It prints the keybinding block instead, and you add that block yourself.

**The keymap is a symlink.** In that case you have to add the keybinding by hand.

**In the meantime.** Enter always submits by default, but Ctrl+J inserts a line break, and so does typing `\` and then pressing Enter. Neither needs setup in any terminal, so multiline prompts remain possible in Zed while the keymap is being sorted out.